# Worked Example: From an Uploaded Spreadsheet to Tracker Entries

Suppose an in-house lawyer runs the `--contracts` mode of the integration-management skill, from the corporate-legal plugin in Anthropic's claude-for-legal repository, and uploads an Excel export from the acquired company's contract management system. The file qualifies because it has the two minimum columns, Contract Name and Counterparty. It also includes the optional Assignment Clause text column, which is blank for one row.

Under the skill's rules, five hypothetical contracts are handled as follows.

- **Contract A** expressly bars assignment without the counterparty's consent and is not in the purchase agreement's Required Consents schedule. It is `consent-required`, sits in Tier 2, and starts as `consent_pending`.
- **Contract B** explicitly permits assignment to successors, which makes it `auto-assign`. It lands in Tier 4 with the status `no_action`.
- **Contract C** lets the counterparty terminate on a change of control triggered by the deal. Its mechanism is `coc-provision`, its tier is 3, and its initial status is `coc_triggered`.
- **Contract D** places no restriction on assignment, so it classifies as `auto-assign`, but it is named in the Required Consents schedule. That listing overrides the tier to 1 regardless of mechanism. Consent must be obtained by a hard deadline, `pa_deadline` is populated from the schedule, and the status begins at `consent_pending`.
- **Contract E** is the row with no clause text. Its `assignment_mechanism` is set to "not_reviewed", it is flagged for follow-up, and its status is `not_reviewed`.

The skill's fifth mechanism value, `silent`, does not come up in this sample. It applies when the contract itself contains no assignment clause, and it leads to Tier 2.

Every contract gets its own tracker entry holding the extracted fields: counterparty, type, value, mechanism and tier.